**The two report scripts under `shared/evals/report/`**

`shared/evals/report/` holds the HTML report builders for the claude-api skill's `/claude-api hillclimb` loop, which iterates on a Claude-powered app against a fixed eval. Both paths below are relative to the skill's base directory:

```
shared/evals/report/build-report.mjs        (full viewer, preferred)
shared/evals/report/build-report-lite.mjs   (fallback)
```

The full viewer is used whenever it is on disk, and the lite script covers the case where it is absent. Either one runs with `node` or `bun`, pointed at the flow directory `.claude/hillclimb/<flow>/`.